**I hold the Primary Owner role in our Claude Enterprise organization and was planning to handle routine admin work myself, with everyone else on my team as Owner. Any problem with that?**

There are two things to change. First, keep the Primary Owner out of day-to-day admin duty. That role holds actions no other role can perform, so it deserves special attention.

Second, don't make everyone an Owner by default. Give each admin the least-powerful role that covers their job, choosing from the built-in roles (Primary Owner, Owner, Admin, User) or a custom role you define. You do still want at least two Owners as lockout insurance. The Roles and permissions help article shows the current capabilities of each built-in role.